A data platform lead at a logistics company was asked to recommend a way for her team's coding agent to work with Dataiku, the platform the company already used. Before passing anything along, she wanted to know who had built the integration and where it was published.

The entry she found was Dataiku Headless, a plugin listed in the Claude plugin marketplace at claude.com/marketplace/plugins/dataiku-headless. Two details on that listing answered her questions. The maker is given as Dataiku, so the plugin comes from the same company whose platform it connects to. The listing also carries the label "Anthropic verified".

In her note to the team she wrote both down: Dataiku Headless, made by Dataiku, marked "Anthropic verified" in the Claude plugin marketplace.